**The callback returns a valid JWT, but the token endpoint turns the exchange down as incomplete. My `exchange` block has just two lines. What's missing? (Self-hosted Claude Managed Agents, `oauth_exchange`.)**

Those two lines are the basic shape, and they produce a minimal request:

```yaml
    exchange:
      token_url: "https://login.example.com/oauth2/token"
      grant_type: "urn:ietf:params:oauth:grant-type:jwt-bearer"
```

By default, the server sends your OAuth token endpoint only `grant_type` and the assertion, which is the signed statement that your callback returned. When the endpoint requires more, add `client_id`, `scope`, `params`, or `auth` inside `exchange`. Find out which of them your endpoint expects and add those. Note that this `auth` sits under `exchange` and is separate from `assertion.auth`, which controls how the server authenticates to your callback.